**Claude in Chrome capability (Enterprise custom roles)**

Claude in Chrome is the browser extension that lets Claude browse and act on web pages on the user's behalf. On Claude Enterprise plans, custom roles have a capability of the same name that grants access to the extension. A member whose role is set to "Custom" has it if any of their custom roles grants it, provided that the feature is enabled at the organization level.